**Nobody on my team archives sessions, and the volumes are piling up. Is there automatic cleanup?**

There is, but you have to enable it. For self-hosted Claude Managed Agents on Kubernetes, set `dispatcher.retentionDays` in `cma-values.yaml`. The chart defaults it to `0`, meaning off.

```yaml
dispatcher:
  retentionDays: 14
```

With this example value, the dispatcher (which assigns each session its sandbox pod) can delete a session's volume after its sandbox has been stopped for 14 days.

Expect a consequence if someone returns to such a session. Its next sandbox starts without the session's files in `/workspace`. The one exception is the session's repositories, which are cloned anew.